Looking for an Anthropic-specific sampling switch, a developer on a parking-finder app comes up empty. His services propagate trace context in B3 format and sample only some requests, and he wants to know how Claude calls fit in.

The Anthropic SDK relies on the application's own OpenTelemetry setup for the W3C `traceparent` header, from which the Claude API reads trace context to nest its spans under the caller's. The application's propagator writes the header, and the application's sampler decides its sampled flag. When that flag is off, the Claude API emits neither the request's span nor the spans beneath it.

Because the parking app uses B3 rather than W3C trace context, it also needs the W3C trace context propagator added. The same applies to any application whose propagator is something other than W3C trace context.